In a Claude apps gateway session, the gateway decides which Opus version and which Sonnet version a Claude Code user receives when selecting a model by alias, for example with `/model opus`. This arrangement started with Claude Code v2.1.352, the release in which the `opus` and `sonnet` aliases switched to resolving to gateway-set versions in those sessions.